The tide-table link sits right there in the system prompt, yet a kayak-tour company's scheduling agent never opens it. Moving the link into an uploaded file changes nothing, and web access is already on for the server.

Agents on self-hosted Claude Managed Agents fetch only URLs that arrive from certain places: a user message, a custom tool result, a search result, or a page that was already fetched. A URL that appears only in a system prompt, a file or an MCP tool result doesn't qualify for `web_fetch`, the tool that reads pages. Both of the developer's attempts fall in the excluded group.

The fix is to send the URL in a user message, for example by having the application include the tide-table link in the message that asks for the day's schedule. Any server-wide domain limits still apply to that link.